Results still have to reach a Claude Fable 5.1 lead agent that has moved on after launching subagents in a coding task. Because the launch tool came back before the delegated work was complete, the output needs another route into the conversation. The application waits until a given subagent has finished and then delivers that subagent's result to the lead. The vehicle for this delivery is a `user` message later in the conversation.